**Worked example: planning upgrades for a long-conversation app on the Anthropic TypeScript SDK**

A team maintains a TypeScript chat application on version 0.53.0 of anthropic-sdk-typescript. Its conversations run long, and the team writes a wish list of context, caching and streaming features. Each wish maps to one release.

1. *Fine-grained tool streaming.* Support for `fine-grained-tool-streaming-2025-05-14` was added in 0.54.0 on 2025-06-11, one release above the team's version.
2. *The `context-1m-2025-08-07` beta.* Version 0.60.0 added it on 2025-08-13.
3. *Cache control with a 1-hour TTL (time to live).* The same release, 0.60.0, made it generally available, so wishes 2 and 3 share an upgrade even though only one of them was a beta.
4. *Context management.* These features came with Claude Sonnet 4.5 support in 0.65.0 on 2025-09-29.
5. *Clearing thinking in context management.* That ability was not part of 0.65.0, and it followed in 0.68.0 on 2025-10-28.
6. *Autocompaction.* Version 0.71.0 added it on 2025-11-24, alongside Claude Opus 4.5, Effort, advanced tool use features and Computer Use v5.
7. *Automatic caching.* The SDK added this as top-level cache control in 0.78.0 on 2026-02-19.

The team can now stage the work. Moving to 0.60.0 covers wishes 1 through 3. Moving to 0.68.0 adds wishes 4 and 5 and brings Claude Sonnet 4.5 support. Version 0.71.0 covers wish 6 and makes Claude Opus 4.5 available in the SDK. Only 0.78.0 satisfies all seven, so it is the lowest target for a single upgrade.